**Model ID and launch date for Claude Sonnet 5.5?**

*Need the ID string. Also, was it Claude API only at first, with the clouds coming later?*

The ID is `claude-sonnet-5-5`, and Anthropic launched Claude Sonnet 5.5 on September 28, 2026.

It was not limited to the Claude API. The launch announcement listed five places where the model was available:

- the Claude API
- Claude in Amazon Bedrock
- Claude Platform on AWS
- Claude Models on Google Cloud (Google managed)
- Claude in Microsoft Foundry

If you are upgrading an existing app, note that the launch came with a warning that code written for Claude Sonnet 5 can break on Claude Sonnet 5.5.